New hires at a retail chain get help from an onboarding assistant, written in Go, whose agent talks to a shift-calendar tool server and an equipment-request tool server over MCP. The developer wants the sandbox locked down but those two servers reachable.

A Claude Managed Agents (beta) cloud environment with `limited` networking offers two routes. One is to put each server's host in `allowed_hosts`. The other is to set `allow_mcp_servers` to `true`, which opens the MCP server endpoints configured on the agent beyond whatever `allowed_hosts` contains. It defaults to `false`, and with neither route taken, session creation fails with a 400 error.

In the Go SDK the switch is `AllowMCPServers`. C# spells it `AllowMcpServers`, Java `allowMcpServers` and PHP `allowMCPServers`. The second route in the Python SDK:

```python
environment = client.beta.environments.create(
    name="onboarding",
    config={
        "type": "cloud",
        "networking": {"type": "limited", "allow_mcp_servers": True},
    },
)
```